**Lowering input cost through cache hits**

Tokens that are cached are cheaper than base input tokens, which gives builders of Claude agents a reason to get as many cache hits as possible. Anthropic recommended shaping the agent harness (the loop, tools, context management and guardrails around Claude) toward that goal in an article dated April 2, 2026. The mechanism relies on markers in the prompt: context up to the marker is written to the cache, and the Claude API checks for a match against earlier entries. These markers are called cache breakpoints.